**Q: The oncall-kit's morning summary stays silent on days when nothing is going on, yes? I don't want another daily post to ignore.**

Yes. The morning sitrep, routine 5 in `templates/routines.md` of Anthropic's oncall-kit, tells Claude to post nothing at all if there are no open incidents and no log-tier entries.

It is a read-only prompt that runs on weekdays. Claude is told to read `paging-log.md`, the `lessons.md` entries since the last sitrep, and the open incident records, then post at most 6 lines. Those lines cover each open incident (its state plus a one-line story for a fresh reader), yesterday's log-tier observations worth a human eye, and any zombie. A zombie is an incident that is open and has been silent past a threshold, 24h in the template, per the lifecycle rules in `ONCALL.md`.